**Why a teammate's direct message doesn't reach your Claude Code session**

Suppose you bridged a chat app into Claude Code with a channel plugin, and a teammate sends a direct message that never shows up in your session. The likely cause is that you haven't added that teammate yet. Claude Code's Telegram, Discord, and iMessage plugins, the research preview channels that push chat messages into an open session, let other people's direct messages through only after those people are added. The list that decides this is called the sender allowlist.